**Q: My server logs show more than one bot name that seems to belong to Anthropic. Isn't there just one crawler?**

Anthropic runs three separate web robots, each with its own job. ClaudeBot gathers public web data for model development. Claude-User retrieves web content at a user's direction, when someone asks Claude a question. Claude-SearchBot handles web search, working to improve the quality of search results.

The split exists to give website owners transparency and choice. Because each purpose has a distinct bot, you can set your site preferences bot by bot, letting in the ones you want reading your content and limiting the others. You could, for instance, restrict ClaudeBot and leave Claude-User and Claude-SearchBot enabled.